**Two buttons for an admin: add funds or lift the limit**

A school district's curriculum builder stops partway through a unit plan because its allowance is spent. The developer is designing an admin panel and needs to know which choices will get the plan moving and how to validate the input.

The builder runs on Claude Managed Agents, where the paused session shows `stop_reason: budget_reached`. Two budget updates resume it.

The first sets a new value above the consumed list cost. What counts is the amount already spent: the new figure may be higher or lower than the old cap. The panel can compare the entry with `list_cost` from the latest `session.usage` event. Budget amounts are in cents, so "500" is $5.

The second removes the budget altogether:

```json
{ "budget": null }
```

After either update is accepted, the paused work picks up automatically.